**Is there a way to show Claude typing live in my web page without shipping my API key in the JavaScript bundle?**

Yes. Keep the key on a TypeScript server, call Claude there, and relay the stream with the SDK's helpers.

```typescript
// Server
const stream = client.messages.stream({
  model: "claude-opus-5-6",
  max_tokens: 64000,
  messages: [{ role: "user", content: "Write a story" }],
});
return new Response(stream.toReadableStream());
```

```typescript
// Browser: res is the response from your server
import { MessageStream } from "@anthropic-ai/sdk/lib/MessageStream";

const stream = MessageStream.fromReadableStream(res.body!);
stream.on("text", (text) => console.log(text));
```

The browser half needs no API key. Before you ship it, decide what visitors may see: this relay passes along every event, and that includes thinking and tool calls. When those should stay out of the page, have the server send only the text.